**What comes back from the Access Transparency inclusion proof endpoint, and in what order are the hashes?**

`GET /v1/compliance/transparency_log/inclusion` on the Claude Compliance API (the transparency log is in beta) returns JSON with four fields:

- `type` is always `transparency_log_inclusion_proof`.
- `leaf_index` is an integer echoing the log position you requested.
- `hashes` is an array of base64 sibling hashes forming the audit path through the Merkle tree. The order runs from the leaf up to the root.
- `checkpoint` is a string holding the latest signed checkpoint, the statement that commits to the log's entries.

Verify the proof against that returned checkpoint. The tree size is carried inside it.